**Repeating a launch design that came out well**

Getting launch graphics right with Claude can take a first request and then follow-up corrections. A marketer who wants the next launch handled the same way can keep that work for reuse. Claude can capture the process, including the refinements made along the way, so it can run those steps again on a later launch design. The feature that holds the saved process is called a skill, meaning written-down steps that Claude follows.